Deciding for yourself which tool calls of an interrupted turn get executed requires manual handling on a message thread, the Anthropic Ruby SDK's beta server-side conversation. Complete the turn using `thread.send_message`, find its calls in `thread.messages`, and answer them in your own code. The automatic route gives no such choice: the turn's earlier calls are run too, although the yielded message doesn't show them, and a previous `break` at a call does not keep it from running. That is how a resuming runner from `thread.tool_runner` behaves.